**Timeline: a stacked pull request under the pull request review crew**

This timeline follows a stacked pull request, meaning one opened into another branch instead of the default branch, in a repository that runs the pull request review crew (`pr-review-crew` in anthropics/claude-quickstarts) in enforce mode with a GitHub merge queue.

**Opened against the branch below.** The crew reviews the pull request against that branch, so it sees only this pull request's own change. `crew.toml`, rules files and protected paths still come from the default branch, never from the branch below.

**People counted.** The number of approvals needed goes on a check of its own, `review-crew / people (stacked)`. A pass earned against another branch therefore never satisfies the required check on the default branch. One exception applies: when GitHub itself ties the pull request to a stack whose base is the default branch, that branch's required checks apply to every layer, so the crew sets `review-crew / people` there.

**The pull request below merges, and this one is retargeted to the default branch.** Its check now waits until the crew has reviewed the pull request whole and counted people for the new base. The new count never drops below an earlier one.

**Entered into the merge queue.** GitHub asks for the required checks again on the queue's own commit, and the crew's queue job answers for `review-crew / people`. It passes the check only when the pull request's own people check passed, on the same head, set by the same app. In any other case it fails the check, and the queue drops the pull request with a reason. A pull request from a fork always fails, as does one whose people check lacks the crew's own title. In observe mode the queue job sets nothing.